**Q: My MCP tunnel Helm install fails to authenticate. I accepted the audience the Console suggested for the federation rule, so that part must be fine?**

That is a likely cause. The Claude Console's federation-rule form suggests `https://api.anthropic.com`, but the Anthropic Helm chart for MCP tunnels (research preview on Claude Platform) defaults to the audience `api.anthropic.com`, without a scheme. Authentication fails unless the two values are identical byte-for-byte.

Change one side. You can set the Workload Identity Federation rule's audience to `api.anthropic.com`. Or keep the rule as it is and override the chart in `values.yaml`:

```yaml
api:
  wif:
    audience: "https://api.anthropic.com"
```